Keeping CRMs, plans, and follow-ups up to date automatically, spotting life events that call for outreach, and surfacing growth opportunities and service gaps across a firm's book of clients all draw on one shared record. That record is a client profile assembled from what clients say to their financial advisors, and it is meant for the entire firm to act on. This is how the Claude Marketplace listing for Zocks, an AI assistant for advisors, describes the way the product works.